**`kubectl create secret generic tunnel-setup` for a new setup token**

`kubectl create secret generic tunnel-setup` stores a Claude Enterprise MCP tunnel's new setup token on Helm. If the old Secret holds the wrong credential, record which one before deleting it. The script reads the token at a prompt and creates the Secret only when the value is non-empty:

```bash
kubectl -n mcp-tunnel delete secret tunnel-setup --ignore-not-found
(
  printf 'Setup token: '; read -rs TOKEN; echo
  [ -n "$TOKEN" ] && printf %s "$TOKEN" |
    kubectl -n mcp-tunnel create secret generic tunnel-setup \
      --from-file=setup-token=/dev/stdin
)
```

Success prints `secret/tunnel-setup created`. Substitute another install name for `mcp-tunnel` if you use one. Research preview tunnels need release 3.0.0 or later.